**A saved key isn't sent to `api.anthropic.com` or `pypi.org`**

If a program in a Claude Code cloud session calls the Claude API at `api.anthropic.com`, a key saved on the environment as a network secret won't be added to the call. Requests to the public registries `registry.npmjs.org`, `jsr.io`, `npm.jsr.io`, `pypi.org`, `files.pythonhosted.org`, `index.crates.io`, and `proxy.golang.org` also go out without it. These eight hosts are among the destinations permanently excluded by the agent proxy, the Anthropic component that attaches secrets to requests.